A team runs a render farm assistant that starts video exports on the Claude Messages API. Claude's last reply was cut off by `max_tokens` in the middle of a tool call, so the app left it out of `messages`. An export has now finished, and the developer wonders whether to rebuild the final `user` message from scratch.

With async tools, an application answers a slow call with a `tool_result` whose `status` is `"running"` and delivers the outcome later. Claude can call the declared wait tool when it has nothing to do until a result arrives. After a response is left out, the `user` message sent last still ends `messages`, so the new result goes there.

Add or replace only the block for the call that has news, and leave the other blocks untouched. An answer to a wait call also stays beside the new result, since it records how that wait ended.